**Trying to trace a request through the MCP tunnel containers. Which settings connect cloudflared to the proxy?**

Three settings do it in the Docker Compose deployment of MCP tunnels on Claude Platform (research preview). Two belong to the `cloudflared` service:

```yaml
cloudflared:
  command: tunnel --no-autoupdate run --url http://localhost:8080
  network_mode: "service:mcp-proxy"
```

The third is in `config/mcp-proxy.yaml`:

```yaml
listen_addr: ":8080"
```

Incoming traffic passes through cloudflared, which forwards it to the `--url` target. The proxy is listening on that same port, 8080. The address says `localhost`, and that works across two containers because `network_mode: "service:mcp-proxy"` puts cloudflared inside the proxy's network namespace. From there the proxy picks the upstream MCP server using its `routes` map.